The recommended session order for Zoom Cobrowse, as given in the Cobrowse runbook of the Zoom plugin for Claude, has three steps. First, the customer gets a customer JWT (JSON Web Token) and starts the session. Second, the PIN is generated on the customer side, through the `pincode_updated` event. Third, the agent gets an agent JWT and joins with that PIN. Starting the agent flow before the customer session is active often causes join failures.